Months ago, Farid copied a block of environment variables from a colleague's dotfiles and forgot about them. Today he can't get the cloud-based multi-agent review in Claude Code going, even though his account, plan and version all check out.

One remaining requirement of ultrareview, the research preview behind `/code-review ultra`, is feature-flag fetching. Claude Code skips that fetch when certain environment variables are set, and `CLAUDE_CODE_DISABLE_NONESSENTIAL_TRAFFIC` is one such variable.

Farid searches the block he copied and finds that variable among the exports. While it is set, Claude Code doesn't fetch feature flags, so the ultrareview requirement isn't met. He can remove it, along with any other variable that stops the fetch. If he prefers to keep it, `/code-review` remains available for reviewing his changes locally.